**`managed-agents-2026-04-01` and what comes with it**

`managed-agents-2026-04-01` is the header value under which memory stores in Claude Managed Agents self-hosted sandboxes are offered, in beta, on the Claude API. Sessions in this feature are stateful resources, and their transcripts persist until you delete them. The feature is not eligible for zero data retention (ZDR). One exception exists: self-hosted Managed Agents under Legacy ZDR.